Delete Service Account Workspace Member is the Claude API endpoint, within the beta organization API, that deletes a service account workspace member. It uses the DELETE method on a path containing `{workspace_id}` and `{service_account_id}`:

```
DELETE /v1/organizations/workspaces/{workspace_id}/service_accounts/{service_account_id}
```

An OAuth access token with the `org:admin` scope is required, and Admin API keys are not accepted. The Get and Update endpoints share this path but use GET and POST respectively.